Hana keeps telling Claude Code the same things: how to run one test file, and not to imitate the old code in `src/legacy/`. Those belong in `CLAUDE.md`, which Claude Code loads into every session. It should hold only what Claude couldn't work out from the code:

- the exact test, typecheck and lint commands, and how to run a single test file
- places where the code misleads, such as an old pattern that new code must not copy or a directory that looks unused but isn't
- decisions outside the repo: the agreed error helper, how deploys work, what needs a migration review
- anything she has already corrected twice

```markdown
# Commands
- Run one test file: pnpm vitest run path/to/file.test.ts
- Typecheck: pnpm tsc --noEmit

# Conventions
- Use the error helpers in src/lib/errors.ts, never throw raw strings
- src/legacy/ is still live but don't copy its patterns into new code
```